An immunologist has a long list of proteins from a drug-resistant pathogen and can test only a few. He needs to estimate which ones the immune system is likely to react to.

EDEN-Immunogenicity is meant for this ranking problem. It is the vaccine target prioritisation capability of the EDEN by Basecamp Research connector for Claude. Using embeddings from EDEN, Basecamp Research's biological foundation model, it predicts the probability that a protein-coding antigen will trigger an immune response. The immunologist can use those probabilities to decide which antigens come first.

On performance, Basecamp Research reports an AUROC of 0.85 on external validation data. The connector's tools include `predict_immunogenicity`, and it is for research use only.